The vendor-check skill in Anthropic's Legal Productivity Plugin produces a consolidated report on a vendor's agreements. It opens with this header:

```
## Vendor Agreement Status: [Vendor Name]

**Search Date**: [today's date]
**Sources Checked**: [list of systems searched]
**Sources Unavailable**: [list of systems not connected, if any]
```

Five headings follow: Relationship Overview, Agreement Summary, Gap Analysis, Upcoming Actions and Notes. The Agreement Summary records where each executed copy is stored, and Notes holds relevant context from email and chat searches.